**Q: I run support for a small company and keep seeing "90% automation" attached to Kodif. Is that what every client gets?**

No. In Anthropic's case study on Kodif, the customer support automation platform that uses Claude in Amazon Bedrock, the 90% figure belongs to one client, Trust Wallet, which automated 90% of its crypto support tickets. Halo Collar's result was 75% of tickets automated. For the wider picture, the case study reports 65-75% automation across diverse client implementations. Trust Wallet's 90% therefore sits above the 65-75% band, and Halo Collar's 75% sits at the top of that band.